`claude-sonnet-4-6` (Claude Sonnet 4.6) has no Azure-hosted version on Microsoft Foundry and runs only hosted on Anthropic. The restriction also covers Claude Opus 4.7 (`claude-opus-4-7`), Claude Opus 4.6 (`claude-opus-4-6`) and the deprecated Claude Opus 4.5 (`claude-opus-4-5`). Claude Fable 5.2 (`claude-fable-5-2`), Claude Fable 5.1 (`claude-fable-5-1`) and Claude Fable 5 (`claude-fable-5`) are limited in the same way. Claude Opus 5.6 and the Claude Mythos 5.2, 5.1 and 5 models are likewise Anthropic-hosted only.